**`--remove-session-state`**

`--remove-session-state` is a startup flag for a runner in a Claude Code self-hosted environment, a public beta on Team and Enterprise plans that runs cloud sessions inside your network. With the flag, the runner deletes a session's per-session directories, the entries under `<base-dir>/_sessions/`, as that session ends. Deletion is best-effort: a runner killed before its cleanup runs leaves the directories behind. The flag doesn't affect the repository's canonical clone or files that a session wrote elsewhere on the host, such as in the temporary directory.